**Two lists that belong together**

After an afternoon of work on a recipe assistant, Mei has two Python lists. One holds passages from a cookbook, and the other holds a numerical vector (an embedding) for each passage. She has been matching them up by position and wants them saved as pairs in a searchable place.

Step 3 of the RAG (Retrieval-Augmented Generation) flow in the Claude Academy course "Claude with Amazon Bedrock" does this. It creates a vector store from the course's custom `VectorIndex` class and adds each embedding with its source text as metadata:

```python
store = VectorIndex()

for embedding, chunk in zip(embeddings, chunks):
    store.add_vector(embedding, {"content": chunk})
```

`zip` walks through both lists together. Each `add_vector` call takes the embedding first and a dictionary second, with the passage text under the key `"content"`. That metadata lets later searches return meaningful results.